**Linking a URL elicitation to the request that failed**

An MCP server sometimes wants the client to see plainly that an elicitation belongs to one specific failed request. It can deliver the elicitation in that request's error response instead of issuing a separate `elicitation/create` call. The client has to handle both deliveries as equivalent, and it may rerun the failed request by itself after the elicitation succeeds, for instance upon receiving a completion notification. The error used for this is `URLElicitationRequiredError`, code `-32042`, from Model Context Protocol proposal SEP-1036, created 2025-07-22; the current specification is authoritative for present requirements.